To create a Zoom user account and then schedule a meeting for that user, only one skill of the Zoom plugin (anthropics/knowledge-work-plugins, `partner-built/zoom-plugin`) is needed, and it is applied two times: zoom-rest-api handles account creation, then meeting creation. An integration that wants to receive the user activation event can add a second, optional skill named webhooks. This ordering comes from the plugin's guide "User and Meeting Creation Chain".